The attribution header is a marker on emails that Claude sends through the Microsoft 365 connector's write tools, and it identifies those emails as agent-initiated. File writes, calendar writes, and Teams messages aren't currently tagged. Calendar changes are still visible to other people: when Claude creates or updates an event, Microsoft 365 automatically sends the attendees an invitation or an update notice.